The size and length of a job point to where Claude should run its code in Claude Science. A large or long-running job belongs on a server, lab machine, or cluster. When the goal is to keep data loaded for longer, the user's own computer fits best. For a quick analysis of a small dataset there is nothing to set up, because Claude Science runs code in Anthropic's cloud by default.